**Putting a service account in a workspace and taking it out, in TypeScript**

Giving a service account membership in a workspace is a POST that yields a `ServiceAccountWorkspaceMember`, and the Anthropic TypeScript SDK exposes it as `client.organization.serviceAccounts.workspaces.add`. Checking which memberships the account has is a GET that yields a `ServiceAccountWorkspaceMembersPageCursor`, exposed as `list` in that namespace. Ending a membership is a DELETE that yields a `WorkspaceRemoveResponse`, exposed as `remove`. The leading argument changes for removal: it is the workspace ID, whereas the other calls lead with the service account ID.

```
// POST /v1/organizations/service_accounts/{service_account_id}/workspaces
client.organization.serviceAccounts.workspaces.add(serviceAccountID, { ...params })

// GET /v1/organizations/service_accounts/{service_account_id}/workspaces
client.organization.serviceAccounts.workspaces.list(serviceAccountID, { ...params })

// DELETE /v1/organizations/service_accounts/{service_account_id}/workspaces/{workspace_id}
client.organization.serviceAccounts.workspaces.remove(workspaceID, { ...params })
```